A developer at a local newsroom runs an MCP tool that wraps a third-party geocoding API. When a story spreads, many readers ask about the same address, and the upstream quota drains. His instinct is to tighten the rate limits.

The abuse-protection reference in the `build-mcp-app` skill, part of Anthropic's `mcp-server-dev` plugin, puts caching first. For tools that wrap a third-party API, it calls an in-process LRU (least-recently-used) cache the primary cost control. The cache is keyed on the normalized query, has a TTL of hours, and keeps secrets out of the key.

Two benefits follow: repeat queries become free, and the cache absorbs thundering-herd load, where many identical requests arrive together. In the reference's words, "Rate limits are the safety net, not the first line." The developer adds the cache for repeated address lookups and keeps his rate limits behind it.